**Install command for the JFrog plugin in Claude Code?**

Run this:

```
claude plugin install jfrog@claude-plugins-official
```

The identifier to type is exactly `jfrog@claude-plugins-official`. That command installs JFrog's official plugin, which connects Claude Code to your JFrog Platform. Installation is the first of two conditions for using it, because the plugin also has to be authenticated. After both steps are done, you interact with Claude Code in natural language as usual, and the requests that are relevant get routed through JFrog for action.